`/claude-api` is a command that takes a plain-language instruction, and two such instructions support a migration to Claude Opus 5.6. The first has Claude migrate an existing project:

```text
/claude-api migrate this project to claude-opus-5-6
```

The second has Claude check what would break and tells it to leave the code alone:

```text
/claude-api list what breaks moving to claude-opus-5-6. Don’t edit code.
```

Both name the target model by its ID, `claude-opus-5-6`.